**Q: Is the Claude I call through the API just a raw pretrained model? I figured helpfulness came automatically from training on lots of text.**

Pretraining alone doesn't produce it. According to the evaluation output in the Claude Cookbook's "Retrieval augmented generation" guide (July 2, 2024, recorded with Claude 3 Haiku and Claude 3.5 Sonnet), a pretrained model, one initially trained on unlabeled text, is not inherently good at following instructions or being helpful.

The Claude model available through the API went further than that stage. It was enhanced through fine-tuning and RLHF (reinforcement learning from human feedback), and that additional training turned a basic language model into a helpful assistant that is more capable and better aligned with human needs.